**The `interleaved-thinking-2025-05-14` header is on every request, yet Claude Opus 4.5 goes from one tool call to the next without reasoning in between. Surely the header switches it on?**

The header is only half of the requirement. Claude Opus 4.5 does interleaved thinking (reasoning about a tool result before the next call or the answer) only when a Messages API request has two things together: the `interleaved-thinking-2025-05-14` beta header and extended thinking. A request that carries the header but doesn't use extended thinking won't interleave on this model. Claude Haiku 4.5 follows the same rule.

Check whether your requests use extended thinking, and bear in mind that it is deprecated and that interleaving on these two models has beta status.